To work out whether a teacher uses Illustrative Mathematics before asking them anything, Claude is directed to read the whole conversation rather than only the latest prompt. A mention of "IM 360", a cool-down, MLRs, "Stronger and Clearer Each Time" or an IM unit or lesson is a signal. So are the names "IM" and "Illustrative Mathematics", and so is context that makes use of the curriculum probable. Any such signal makes the lesson "IM-confirmed", and their absence makes it "not IM-confirmed". The rule is the curriculum detection step in `references/math.md` of the `k12-lesson-plan-creation` skill for Claude for Teachers.